# Briefing: who reads contract text in Contract Reasoning, and with what tools

Anthropic's Claude for Healthcare plugin includes a contracts skill, Contract Reasoning, that treats contract text as untrusted input. Its design aims to keep the blast radius "structural, not behavioral". Three kinds of worker read that text, and each has different powers.

**Extraction sessions hold nothing.** In the primary sweep, each document goes to a one-shot session spawned with every tool disabled (`--disallowed-tools "*"`). Emitting findings is all it can do. Reader agents take over only for the rescue pass, which handles documents the sweep couldn't finish, and on surfaces that lack a `claude` CLI.

**The MCP reader holds five tools.** `documents-reader-mcp` gets `find` and `coverage`, which are its only writes, along with `doc_search`, `doc_text` and `shard_prompt`. It has no `sql`, `write` or `drop`, and neither of the two tools that accept a directory. An earlier wildcard granted all of them before this enumerated list replaced it. The limits apply only when the plugin's own readers spawn, so the sweep instructions refuse to swap in a general agent when those readers are missing.

**The CLI reader holds a scoped shell.** `documents-reader-cli` needs a shell to reach the engine and is granted `Bash(node:*)` with no ToolSearch. A `curl` or `rm` planted in a poisoned contract is refused. However, `node -e` can run anything, so the scope makes an injection costlier without containing it. The README calls this the weaker path and recommends the MCP path when it is available.

Even with these controls, the README ends its security notes with a flat warning: "Don't run this on a corpus you don't trust."